**What can run arbitrary code as you in Claude Code**

Arbitrary code running on your computer under your own user privileges is a capability you hand over when you install a Claude Code plugin. The time to decide whether you trust that code is before installation: look at what the plugin adds and where it comes from. A developer who is about to add a plugin to Claude Code should treat it as software that will act with that developer's privileges, and should review it first.